Late one night, the sole engineer of a school-timetable assistant is dumping two consecutive Claude API requests to files and comparing them by eye. The second request should have reused the long scheduling rules from the first, but it did not, and the payloads run to thousands of lines built by several helper functions.

Claude's cache diagnostics feature does this comparison for prompt caching. It has the API compare consecutive requests and report where the prompt prefix diverged. The prefix is the opening portion that must be identical for a cache hit. Diagnostics automatically handles many of the manual troubleshooting steps, which otherwise include confirming that cached sections match, that explicit `cache_control` markers are in the same locations, and that `tool_choice`, images, thinking configuration and `output_config.effort` are consistent. Once the report shows which part differs, the engineer can fix the helper that produces it.